The `/v2` suffix closes the module path of the Anthropic Go SDK, the library that Go applications use to call the Claude API. It appears in the install command and in the main import, whose package name is `anthropic`. It also appears in the path of the `option` package, which provides functional options such as `option.WithAPIKey`.

```bash
go get github.com/anthropics/anthropic-sdk-go/v2
```

```go
import (
	"github.com/anthropics/anthropic-sdk-go/v2" // imported as anthropic
	"github.com/anthropics/anthropic-sdk-go/v2/option"
)
```